The message `owner: Invalid input` tells the author of a Claude Code plugin marketplace that a required field is missing, in this case `owner`, one of the three fields that `marketplace.json` must have along with `name` and `plugins`. A message shaped like `json: Invalid JSON syntax: <reason>` means that the JSON has a syntax error. Both messages come from `claude plugin validate`, which you run in the shell on the marketplace directory, for example `claude plugin validate ./my-marketplace`.